# The `skills/get` method in the MCP Skills Extension

SEP-2640, the Skills Extension for the Model Context Protocol (created 2026-04-23, status Final), describes how an MCP server serves Agent Skills. A skill is a directory of files containing at least a `SKILL.md`, and each file is exposed as an MCP resource. Any server that declares the `io.modelcontextprotocol/skills` extension MUST implement `skills/get`, which returns the entry for one skill. The request names the skill in `params.uri`, and that value MUST be the URI of the skill's `SKILL.md`:

```json
{
  "jsonrpc": "2.0",
  "id": 5,
  "method": "skills/get",
  "params": { "uri": "skill://pdf-processing/SKILL.md" }
}
```

The response, shortened here to one resource, wraps the entry in a `skill` object:

```json
{
  "jsonrpc": "2.0",
  "id": 5,
  "result": {
    "resultType": "complete",
    "skill": {
      "uri": "skill://pdf-processing/SKILL.md",
      "frontmatter": {
        "name": "pdf-processing",
        "description": "Extract, fill, and assemble PDF documents",
        "metadata": { "version": "2.1.0" }
      },
      "resources": [
        {
          "uri": "skill://pdf-processing/SKILL.md",
          "digest": "sha256:d5e6f7a8...",
          "size": 5120
        }
      ]
    }
  }
}
```

This object has the same shape and meaning as an entry from `skills/list`, the method that enumerates a server's skills. Its `uri`, `frontmatter` and `resources` fields follow the same rules in both places, and each item in the `resources` array gives a file's `uri`, `digest` and `size`.

An entry describes the skill as the server holds it at that moment. When a host needs current digests for one skill, it repeats the call and avoids enumerating the entire catalog again.

No pagination cursor comes back, since one entry is not a list. The SEP does not settle whether the result should also include `ttlMs` and `cacheScope`, the caching attributes from SEP-2549 that `resources/read` results carry.

As a Final SEP, the document records the design as accepted; the current MCP specification holds the authoritative requirements.